**I saw `platform_telemetry_destination_workspace_added` in our compliance feed, so that workspace is now sending spans to the destination, right?**

Not necessarily. In `GET /v1/compliance/activities`, that activity records only that a workspace was added to a telemetry destination's workspace list, and the effect depends on the type of the list.

With the type "include", the destination covers the workspaces on its list, so it starts to receive the added workspace's spans. With the type "exclude", the destination covers every workspace except those on its list, so adding a workspace makes the destination stop receiving that workspace's spans.

The same activity type can therefore mean that export began or that it ended. Check whether the destination uses "include" or "exclude" before you draw a conclusion.